**Time limit for a UserPromptSubmit hook**

*How long does my prompt-checking hook get in Claude Code? It calls a slow lookup and sometimes needs close to a minute.*

A `UserPromptSubmit` hook, the one that runs when a prompt is submitted, has a default timeout of 30 seconds. If yours needs longer, set the `timeout` field in the hook entry.

Consider the cost before raising it. This hook runs ahead of every prompt and blocks model processing until it completes, so Claude doesn't start on the prompt while your lookup is still running. A hook that gets stuck stalls the session.